# How to share one cached system prompt across agents (Claude Agent SDK, TypeScript)

This procedure is for many agents that run Claude Code's system prompt, the `claude_code` preset, with the same added instructions on different machines or user accounts.

1. **Check the package version.** The `excludeDynamicSections` option needs `@anthropic-ai/claude-agent-sdk` v0.2.98 or later. Its Python counterpart, `exclude_dynamic_sections`, needs `claude-agent-sdk` v0.1.58 or later.
2. **Give every agent the same `append` text.** This string follows the preset in the system prompt.
3. **Add `excludeDynamicSections: true` to the preset object.** The option has no effect on a custom prompt.

```typescript
import { query } from "@anthropic-ai/claude-agent-sdk";

for await (const message of query({
  prompt: "Triage the open issues in this repo",
  options: {
    systemPrompt: {
      type: "preset",
      preset: "claude_code",
      append: "You operate Acme's internal triage workflow. Label issues by component and severity.",
      excludeDynamicSections: true
    }
  }
})) {
  // ...
}
```

After this change the per-user context is sent in the first user message. What remains in the system prompt is the static preset plus the triage instructions, which is the same text for every agent, so the whole fleet can reuse one cache entry.

**Know the cost before you turn it on.** Claude still receives the relocated text, which is at minimum the auto memory directory's location and often the entire auto memory section. It now arrives as part of a user message, though, and instructions there carry marginally less weight than the same words in a system prompt. Claude may follow its auto memory guidance less consistently as a result. Enable the option when cache reuse across sessions matters more to you than that consistency.